A veterinary clinic's visit-prep tool runs an agent whenever an appointment is booked. Its serverless function makes one request to open the conversation and a second to hand over the task, with extra error handling between the two.

Claude Managed Agents (beta) supports that pattern: create a session, which is an agent instance within an environment, then send a user event to start work. It also offers a one-request route. Passing a non-empty `initial_events` list at creation starts the agent loop in that same call, and the session is created directly in the `running` status. No further request is needed. In the Python SDK:

```python
session = client.beta.sessions.create(
    agent=agent.id,
    environment_id=environment.id,
    initial_events=[
        {
            "type": "user.message",
            "content": [
                {"type": "text", "text": "Draft prep notes for today's visit."}
            ],
        },
    ],
)
```

Because the clinic knows the task at booking time, the single call fits.